Marisol manages product at a company that sells scheduling software to gyms. Most of the AI stories she has read are about programmers getting code written faster, and she wonders whether a strong model can do demanding work for her customers that has nothing to do with programming. Anthropic's webinar page for "Building Products on Claude Opus 4.6 — A Customer Success Story with Shortcut and Hex" addresses this under the heading "Beyond code generation." According to Anthropic, both Shortcut and Hex use Claude Opus 4.6 for sophisticated, non-coding use cases that "push the frontier of what AI can do inside a product." The on-demand session explains how each company does this and includes a live demo from each.